A system prompt that varies per request, a tool list that comes out in a different sequence, or changing content placed early in the prompt each alters the bytes that the Claude API compares when caching. Since one differing byte invalidates all that follows, an application should keep its system prompt frozen, order its tools deterministically, and decide deliberately where volatile content goes. These choices are the architectural side of prompt caching, and they stem from its prefix matching.